**Q: When I sandbox-test the claude-for-msft-365-install scripts, one dummy manifest in the Excel folder should be plenty, shouldn't it?**

One is not enough. The plugin's `verify` skill says to seed the test sandbox, a fake `$HOME` holding dummy Office folders, with at least two add-in IDs spread across two Office apps, and to write them in mixed upper and lowercase.

Both properties have caught real bugs, according to the skill. One bug was a cross-app blast radius. The other was a case-sensitive glob, a filename pattern that distinguished capitals from lowercase letters, which reported "already clear" and sent admins to a folder-wide wipe. A single manifest in Excel's folder meets neither the two-ID nor the two-app requirement.